**Q: Data retention is an account setting, so surely it has no bearing on which Claude model I can call?**

A: For Claude Opus 5.6 it does. This model requires 30-day data retention, with one exception: organizations that are eligible to use it with zero data retention. If a Claude API request to `claude-opus-5-6` doesn't satisfy the requirement, the API answers with a 400 error. Two groups should read the model-specific data retention requirements before adopting Claude Opus 5.6: organizations that use zero data retention, and organizations that reach Claude through a cloud platform. Do that check first, ahead of changing the model ID in your code.